**Receiving audio in a headless Zoom Video SDK Linux application**

Headless use of the Zoom Video SDK for Linux is served by a virtual speaker that hands audio to code as `AudioRawData*` (raw PCM). Mixed audio arrives in `onVirtualSpeakerMixedAudioReceived`, and shared audio arrives in `onVirtualSpeakerSharedAudioReceived`. One-way audio arrives in `onVirtualSpeakerOneWayAudioReceived`, together with the `IZoomVideoSDKUser*` user object. The Zoom plugin's reference (anthropics/knowledge-work-plugins) groups the three callbacks under the interface `IZoomVideoSDKVirtualAudioSpeaker`.

```cpp
virtual void onVirtualSpeakerOneWayAudioReceived(AudioRawData* data_,
                                                IZoomVideoSDKUser* pUser) = 0;
```